A warehouse-robotics vendor has services in Go, Java and Python, and each needs to confirm that a customer's downgrade went through. A check copied from one language to another compares against the wrong empty value.

On Claude Platform, after removing the Enterprise Frontier Safeguards (EFS) eligibility mark, the platform retrieves the customer's user profile and reads `programs.efs`. In C# and Go the field is `Programs.Efs`. It usually empties within seconds, and the empty value depends on the SDK language:

- `null` in general
- `None` in Python and Rust
- `nil` in Ruby
- `Optional.empty()` in Java

A value that remains after 10 minutes means that some features might still be in effect, so the vendor contacts its Anthropic account team. The field can also keep or regain its value when Anthropic approved the customer's own application.